Take a workload with 3 million input tokens and 200,000 output tokens. At $4 per million for input and $20 per million for output, it costs $12 plus $4, or $16 in total. Output is a small share of the tokens yet a quarter of the bill, since each output token is priced at five times an input token. Those are the base rates of Claude Opus 5.6, and the Batch API's 50% discount on input and output would bring the total to $8.